**Why a workspace rate-limit listing shows only overrides**

A plain call to `GET /v1/organizations/workspaces/{workspace_id}/rate_limits` on the Claude API can return fewer entries than you expect. A group appears only when the workspace overrides at least one of its limits, and within that group only the overridden limiter types are listed. This narrow view is the standard behavior of List Workspace Rate Limits, and it comes from the `include_inherited` query parameter, which is `false` unless you set it.